**Reviewing a coworker's Claude integration, I see `stop_reason` checks scattered across a few files and missing in others. What's the recommended pattern?**

Check `stop_reason` on every Claude Messages API response and send each value to its own handler. The field says why Claude stopped generating: a tool call (`tool_use`), the output limit (`max_tokens`), a full context window (`model_context_window_exceeded`), a paused server-tool loop (`pause_turn`) or a declined request (`refusal`). One Python function can route all five:

```python
def handle_response(response):
    match response.stop_reason:
        case "tool_use":
            return handle_tool_use(response)
        case "max_tokens":
            return handle_truncation(response)
        case "model_context_window_exceeded":
            return handle_context_limit(response)
        case "pause_turn":
            return handle_pause(response)
        case "refusal":
            return handle_refusal(response)
        case _:
            return next(
                (block.text for block in response.content if block.type == "text"),
                "",
            )
```

The handlers are yours to write. Add a `schema_enforcement_failed` case if you use structured outputs or strict tools.